**Edit the value**, **Get credentials for the correct tunnel** and **Deploy the correct value** are the parts of the Claude Enterprise fix for an MCP tunnel domain or ID that the setup component stored wrongly. They run in that order. The first changes each wrong value without deploying it, the second obtains credentials where the install needs them, and the third deploys the correction. On a research preview tunnel in claude.ai, the fix applies from release 3.0.0 onward.